**Postmortem: intermediate files vanished halfway through a Claude code execution job**

*What happened.* A nightly job called `claude-opus-5-6` through the Claude API with the code execution tool, which lets Claude run Bash commands and edit files in a sandboxed container. The response came back with the stop reason `pause_turn`, the API's signal that it has paused a long-running turn. Our Python client sent the response back unchanged, which is the right way to continue, but it left out the container ID. The follow-up request therefore ran in a new container, and the files written earlier in the turn were lost.

*Fix.* Every continuation now carries the ID from the paused response:

```python
response2 = client.messages.create(
    container=response1.container.id,
    model="claude-opus-5-6",
    max_tokens=4096,
    messages=messages,  # includes the paused response as-is
    tools=[{"type": "code_execution_20250825", "name": "code_execution"}],
)
```

Supplying an earlier container ID keeps created files available across requests. Python interpreter state also carries over with `code_execution_20260120` or later plus programmatic tool calling, although neither REPL state persistence nor programmatic tool calling is available on Claude Haiku 4.5.

*A second bug found in review.* The client treated `expires_at` in the `container` object as the final deadline. That timestamp is a shorter rolling value. The real limit is 30 days after creation, and `expires_at` doesn't report it. A container idle for about 5 minutes is checkpointed, and a request with its ID restores it at any point inside those 30 days.

*Remaining risk.* Past the 30 days there is no restore. A request that names an expired container returns an error, so the client now resends it without the `container` parameter and starts over in a new one.